A Model Context Protocol (MCP) feature can stay Deprecated well past one year. Reaching the twelve-month mark only makes the feature eligible for removal; Core Maintainers are free to wait until the ecosystem has migrated, which spares SDK maintainers from racing the calendar. Apart from expedited removal for an active security risk, twelve months is the shortest window allowed. That minimum, and the permissive removal that goes with it, are defined by SEP-2596, the Specification Feature Lifecycle and Deprecation Policy created on 2026-04-17.